# Troubleshooting Files Made by Claude

These entries cover Claude's file creation feature, in which Claude creates and edits spreadsheets, documents, presentations and PDFs and hands them back for more editing.

**Symptom: You asked for a deck or document and received an artifact, not a file.**
Claude may choose an artifact when the request names no file format. An artifact is edited within Claude and exported when you are done, so you can finish the work there and export it. To get a file from the start, state the format, for example: "Turn these notes into a PowerPoint."

**Symptom: The PowerPoint is useful but doesn't look finished.**
Claude gets a presentation started: it converts documents into slide format, organizes research into a presentation, or transforms notes into a deck. Formatting and finishing touches are the remaining step, and you make them by editing the deck directly.

**Symptom: You are satisfied with the file but can't see how to share it.**
Once iteration with Claude is over, use one of two controls. Click Download, or open the file in Google Drive using the Google Drive icon beside the Download button in the file preview. For generated documents such as reports, memos and technical papers, downloading or exporting to Google Drive takes one click.

**Symptom: You have questions about code execution or file creation security on a Team or Enterprise plan.**
Additional information for those two plans is available under "Configuring network access".